The follow-up request in a Claude API tool search conversation has two fixed parts. Its message history repeats the assistant's content unchanged, with the `server_tool_use` block (Claude's search call) and the `tool_search_tool_result` block (the search results) intact. Its `tools` array is the same as before: the search tool plus every deferred definition. The API expands `tool_reference` blocks wherever they occur in that history, which lets Claude reuse tools found on earlier turns without searching again.